Small text or other fine detail in a big screenshot can escape Claude in Claude Code, because the picture it sees may have been downscaled. The fix is to have Claude cut out the area of interest, using something like ImageMagick via Bash, and open the crop instead. Images reach Claude through the Read tool, which presents four formats visually (PNG, JPEG, GIF, and WebP) and rejects image files above 128 MB.